A handler that parses tool input whenever a block closes needs one extra check on Claude Messages API streams whose request turns on Resumable Messages (beta). Some closed blocks are left out of the final `content`. For those blocks, the handler must neither parse the tool input nor wait for a thinking signature. The stream identifies them with `incomplete: true` on the `content_block_stop` event.